Webflow handles localization in one workflow that covers design, translation, and SEO (search engine optimization). Its Claude Marketplace listing describes this capability under the heading "Reach new markets." The listing says the single workflow means that regional launches go live without a team having to rebuild each site for its region.